Two colleagues at a logistics firm disagreed about what they needed. Marta only wanted someone to check their model test suite for flaws, while Dev wanted a recommendation on which configuration to deploy. The eval-audit-and-sweep skill in Anthropic's anthropics/cwc-workshops repository can serve either of them, because it is a two-phase playbook for getting trustworthy cost-quality numbers out of an existing LLM eval. Phase 1 audits the eval for common reliability issues. Phase 2 wraps the eval in a sweep over models and parameters and produces a recommendation. The two phases are independent of each other: a user may ask for only the audit, only the sweep, or both. Marta can request Phase 1 alone, and Dev can request Phase 2 alone or the full pair.